**Does Claude Code on Windows need Git Bash?**

No. A Windows machine without Git Bash can still run Claude Code, which falls back to the PowerShell tool in that case, so installing Git for Windows is a choice. What Claude Code does need is at least one of the two shells. When it can locate neither bash from Git for Windows nor PowerShell, it reports "Claude Code on Windows requires either Git for Windows (for bash) or PowerShell".